While designing the HTTP service for a Claude-powered support agent, a developer can ask three questions. Will replies flow to the client in real time? Can responses come faster, with fewer unnecessary API calls? Will a conversation continue coherently after the customer leaves and comes back? Each question matches one suggested characteristic of the service. In order, they are Server-Sent Events (SSE), caching and context retention.